**How long should I wait after `auth.claude.com` rate-limits a pushed authorization request, and who sends the retry?**

Your own code sends it. When the Claude Platform OAuth (beta) pushed authorization request (PAR) or token endpoint returns `429` or a `5xx` status with no string `error` in the response, an HTTP client's automatic retries might not run, so issue each retry yourself. Use backoff, and if the response has a `retry-after` header, wait at least as long as it says.

Two cases are checked before this rule. A `501` means Anthropic has turned the endpoint off and must not be retried. A failed refresh goes to refresh-failure handling regardless of its status.